The name an AI security server sees for an upload may differ from the one the member chose. In Inference hooks file checks (beta, and limited to Claude Enterprise organizations), the upload route can substitute its own name for the caller's, and a long name can be shortened. Shortening usually preserves the extension, which makes the characters just ahead of it unreliable for matching, for instance a version suffix at the end of a long title. The value is delivered as `file_name` inside the file frame's `file` object.